A plugin's repository and folder may already have been submitted to Anthropic's directory by some other organization. In that case **Submit for review** is refused in the developer portal at claude.ai/directory/manage. Repository owners who run into this should write to `directory@anthropic.com`, and anyone whose own Claude Console form submission came first should move that submission over to the developer portal. The wording that the portal displays for this conflict is **Already submitted by another organization**.